A student named Tomás downloaded a sample project as a zip file, unpacked it, and wanted Claude Code to experiment on a separate copy of the files. He ran:

```bash
claude --worktree experiment
```

Claude Code answered with `Can only use --worktree in a git repository`.

The `--worktree` flag creates a git worktree, a separate working directory with its own branch. The error appears when two things are true at once: the directory where the flag was passed is not a git checkout, and no `WorktreeCreate` hook is active. That hook, configured in `settings.json`, replaces the default git logic with custom creation steps. Tomás's unzipped folder had no git repository and he had configured no hook, so Claude Code had no way to create the worktree.